**Q: Most of my Claude time goes into Claude Code sessions running locally on my own machine. I'm guessing none of that makes it into my monthly recap. Is that correct?**

That's correct. Claude's monthly recap, which shows how you work with Claude each month, doesn't include work that runs only on your own computer. Anthropic names local Claude Code sessions as an example of such work. If most of your activity is in local Claude Code sessions, that part of your month will be absent from the recap. Separately from local work, some conversations are also left out of the recap, including incognito chats and those that used a health integration or your linked accounts in Personal Finance.